**Q: We set `modelPricing` in Claude Code's server-managed settings, but right after launch `/usage` shows list prices. Did my config not save?**

It may have saved fine. On launches with cached server-managed settings (the configuration Team and Enterprise Owners set in the claude.ai console), most keys apply immediately, but `modelPricing` is an exception. The cached value doesn't apply until the session's own fetch confirms the payload with the server. Until that happens, the cost figures that developers see in `/usage` and in the status line are at list price.

If the fetch keeps failing, the cached `modelPricing` stays withheld, so the figures remain at list price until a fetch succeeds.